An online furniture shop generates thousands of product descriptions with Claude in bulk. Its import script pairs the first result with the first product, the second with the second, and so on. A sofa ends up with text about a desk lamp.

The Message Batches API, which processes Messages requests asynchronously, makes no promise about the order of results. Matching should rely on `custom_id`, an identifier that the developer attaches to each request. A meaningful value, such as the product's stock code, makes the lookup simple. Every request within a batch needs its own unique `custom_id`. One request in the Python SDK looks like this:

```python
from anthropic.types.message_create_params import MessageCreateParamsNonStreaming
from anthropic.types.messages.batch_create_params import Request

request = Request(
    custom_id="sofa-1042",
    params=MessageCreateParamsNonStreaming(
        model="claude-opus-5-6",
        max_tokens=1024,
        messages=[{"role": "user", "content": "Describe a grey three-seat sofa."}],
    ),
)
```